# Support reply: "How much traffic does my batch listing cause?"

You asked why one listing job built on the Anthropic PHP SDK seems to make more network calls than another, and how to observe them.

List methods in the Claude API are paginated: results arrive in pages. Each list response in the PHP SDK carries auto-paginating iterators, and your two jobs use different loops. Here is the beta message batches listing:

```php
$page = $client->beta->messages->batches->list(limit: 20);

foreach ($page->getItems() as $item) {
    echo $item->id, PHP_EOL;
}

foreach ($page->pagingEachItem() as $item) {
    echo $item->id, PHP_EOL;
}
```

The first loop stays on the page already fetched. The second yields that page's items as well as those of every later page, and it makes additional network requests to get them.

For visibility you have two tools. The first is OpenTelemetry tracing: after your application registers an OpenTelemetry tracer provider, the SDK emits a span for each request it sends.

The second is middleware, code that wraps every HTTP request the client sends. This one stamps a random `x-trace-id` header on the request and forwards it by calling `$next`:

```php
use Anthropic\Middleware;
use Psr\Http\Message\RequestInterface;
use Psr\Http\Message\ResponseInterface;

final class TracingMiddleware implements Middleware
{
    public function handle(RequestInterface $request, \Closure $next): ResponseInterface
    {
        return $next($request->withHeader('x-trace-id', bin2hex(random_bytes(8))));
    }
}

$client = new Client(requestOptions: ['middleware' => [new TracingMiddleware()]]);
```

Create the client this way before listing, and the page requests carry the header too.